A text adventure game on Claude Opus 5.5 rewrites its system prompt whenever the player enters a new region, and swaps the tool list as abilities unlock. It also injects a reminder and strips it a turn later. Under the Claude API's preserved thinking check, each `thinking` block is bound to the top-level `system` prompt, the `tools` and the earlier messages, so all three habits invalidate reasoning.

The Claude API has a feature for changing instructions and tools partway through: mid-conversation system messages and tool changes. Its parts are messages with `role: "system"`, `clear_at`, and `tool_addition` / `tool_removal`. The platform documentation covers them at `https://platform.claude.com/docs/en/build-with-claude/mid-conversation-system-messages`. The developer starts there when replacing the rewrites, and checks availability for the game's platform, since the opt-in controls are listed per platform.